# How to auto-install individual plugins from a trusted origin in Claude Desktop on 3P

A *trusted origin* is the origin of your inference gateway or bootstrap server. A `url` plugin marketplace served from one can mark single plugins for automatic installation, with no pin (`manifestSha256`) on the entry. Anywhere else, Claude Desktop disregards the per-plugin preferences in `marketplace.json`.

**Step 1. Keep the configuration entry at `"available"`.** In this `allowedPluginMarketplaces` entry, the host is the organization's gateway:

```json
{
  "source": "url",
  "url": "https://gateway.acme.example.com/claude/marketplace.json",
  "credentialKind": "inferenceCredential",
  "installationPreference": "available"
}
```

Choosing `"auto_install"` or `"required"` here would apply that value to all plugins instead. Choosing `"by_plugin"` (Claude Desktop 20.3155.0 or later) means that a level the entry sets for a plugin overrides the one in `marketplace.json`.

**Step 2. Mark the plugins in `marketplace.json`.** Add `installationPreference` next to the plugin's `name`, with `"auto_install"` or `"required"`. This fragment shows only those two fields:

```json
{
  "name": "expense-policy",
  "installationPreference": "auto_install"
}
```

**Step 3. Give the plugin's archive a `sha256`.**

## What users see afterward

Once you publish a new version, Claude Desktop picks it up with no configuration edit and no relaunch of the app. The two levels differ in what users can undo:

| Mark | User control |
| - | - |
| `"auto_install"` | A user can remove the plugin, and it stays removed. |
| `"required"` | Users can't remove the plugin or turn it off. Claude Desktop reinstalls it for anyone who removed it under an earlier version. |